**`client.beta.organization.federation.rules` (Anthropic Python SDK, beta)**

`client.beta.organization.federation.rules` is the beta resource that manages federation rules at /v1/organizations/federation_rules. Its `create(**params)` method posts to that path, and `list(**params)` gets from it and returns `SyncPageCursor[BetaFederationRule]`. For one rule, `retrieve(federation_rule_id)` sends GET and `update(federation_rule_id, **params)` sends POST to /v1/organizations/federation_rules/{federation_rule_id}. A `BetaFederationRule` is the return type of `create`, `retrieve` and `update`.

```python
# client is an Anthropic Python SDK client; params holds the request parameters
rule = client.beta.organization.federation.rules.create(**params)
rule = client.beta.organization.federation.rules.retrieve(federation_rule_id)
rule = client.beta.organization.federation.rules.update(federation_rule_id, **params)
page = client.beta.organization.federation.rules.list(**params)
```